**Minimal workflow for federated auth with claude-code-base-action?**

The README of the Claude Code Base Action, the GitHub Action that runs Claude Code in workflows, gives this example for Workload Identity Federation:

```yaml
permissions:
  contents: read
  id-token: write

steps:
  - name: Run Claude Code with workload identity federation
    uses: anthropics/claude-code-base-action@beta
    with:
      prompt: "Your prompt here"
      anthropic_federation_rule_id: fdrl_xxxxxxxxxxxx
      anthropic_organization_id: 00000000-0000-0000-0000-000000000000
      anthropic_service_account_id: svac_xxxxxxxxxxxx
```

The job receives two permissions, `contents: read` and `id-token: write`. Next to `prompt`, the step passes three federation inputs to `anthropics/claude-code-base-action@beta`: the federation rule ID, the Anthropic organization UUID and the service account ID. The values shown are placeholders, so you replace them with your own. Neither an API key nor an OAuth token appears in the example.